**Q: Which ways of picking an `ant` CLI profile stick around, and which are gone after one command?**

A: The active profile is the one `ant` uses when a command names none, and `ant profile activate <name>` changes it for later commands. A sign-in that names a profile changes it too: after `ant auth login --profile other-ws`, `other-ws` is active. Return to your day-to-day profile like this:

```bash
ant profile activate default
```

Naming a profile on a command such as `models list` is temporary. Both lines below use `other-ws` once, and later commands still use `default`:

```bash
ant --profile other-ws models list
ANTHROPIC_PROFILE=other-ws ant models list
```

An `ANTHROPIC_API_KEY` or `ANTHROPIC_AUTH_TOKEN` in your environment takes precedence over the active profile and over `ANTHROPIC_PROFILE`.